To watch an agent review a customer account in Anthropic's Agent SDK workshop (anthropics/agent-sdk-workshop), a participant launches the account-intelligence breakout. The default task asks about Pelledryn Data Sciences, whose account ID is A-2201, so the first run already exercises the case with strong usage and a departing executive sponsor. The command names the breakout as its final argument:

```
./workshop breakout account-intelligence
```